A mechanical engineer reads a competitor's patent and notices that everything turns on one word. Read narrowly, her latch design falls outside the claim. Read broadly, it falls inside. She wants someone to tell her which reading is right.

Deciding what a claim term means is called claim construction, and the `/ip-legal:fto-triage` skill in Anthropic's claude-for-legal ip-legal plugin does not do it. Where construction is dispositive, meaning it decides the outcome, the skill flags the term and sets out both plausible constructions without picking one. The engineer's memo would therefore identify the word and show the two readings side by side. For this case, the skill's recommended next step is a full freedom-to-operate study by registered patent counsel, with the instruction "Do not launch on this triage."